**Q: My understanding is that once the VM behind a Claude Code cloud session is reclaimed, a half-finished workflow's results go with it. Correct?**

No, they survive. In a cloud session, Claude Code also saves a dynamic workflow run's results together with the session's conversation history, and that history outlasts the VM being reclaimed. Reopen the session and ask Claude to relaunch the workflow. Agents that had completed still return their saved results. If Claude Code can't find the run's saved results at all, the relaunch fails with a `nothing to resume` error, and you then ask Claude to start the workflow over as a new run.